The Compliance API's off state affects new recording and leaves stored events alone. Events that were recorded before it was turned off aren't deleted. Once the Compliance API is turned back on, recording resumes. One warning applies to the time in between: activity that wasn't recorded while the Compliance API was off can't be recovered afterward, so the history keeps a gap for that period.